Does a developer have to settle on one technique for keeping an agent's tool context under control on Claude Platform? No. Too many definitions in context, the cost of the definitions that stay, and outdated tool results are distinct parts of the problem, and a long-running agent can treat all three simultaneously with tool search, prompt caching and context editing. Programmatic tool calling, the fourth approach, is likewise combinable with the rest.